**Varying `tool_choice` or `metadata` from turn to turn**

An agent built on Claude Sonnet 5.6 might send a different `tool_choice` on each turn, attach new `metadata`, or adjust `thinking.display`, all while returning earlier thinking blocks. None of these edits counts against those blocks. The same holds for `model`, `effort`, and `max_tokens`. The test that returned thinking must pass on models with preserved thinking is the prefix check, and it compares only the system prompt, the tool list, and the messages. Editing one word of a tool description does count, because that text is part of `tools`.